The harness-integrity gate is not optional when the Claude API skill's `runner-scaffold.mjs` is replaced by a runner written by hand in the project's language. The replacement computes a sha over the runner file plus `_state.json.harness_paths` and refuses to run on a mismatch until the user re-approves. An AI agent never gives that approval. The hand-written runner also retains the `--variant`, `--model` and `--reps` flags, rep-aware filenames with resume, backoff, a per-case wall-clock ceiling and a failure sidecar.